Claude Code operates directly in a developer's terminal or IDE, with full access to read and modify the codebase. This sets it apart from web-based chatbots, which analyze code snippets pasted into a browser. Anthropic's article "What are the key benefits of transitioning to agentic coding for software development?" calls Claude Code "the most comprehensive solution for developers" who are ready to adopt agentic coding, where AI agents execute entire tasks autonomously.